Whether an administrator starts in the inbox or in the product, the destination is the same: the flagged Claude Managed Agents agent's findings, arranged under the session each one belongs to. Someone already looking at the list of risks selects the risk on the **Risk detection** page. Someone reading the email about the flag clicks **Review flagged agent**.